The Pipe17 connector lets Claude read the records in a user's Pipe17 account: orders, shipments, fulfillments, inventory, products, customers, locations, integrations, routing rules, automations and exceptions. Pipe17 is an order management system, and this data comes from the sales channels, ERPs (enterprise resource planning systems), warehouses and 3PLs (third-party logistics providers) that the user connects to it.